# Questions and Answers Before Installing the Dazzer Plugin

**What is Dazzer?**
It is a plugin in the Claude plugin marketplace. Its listing introduces it as "a memory you and your team's AI tools read from and save to," so the memory serves both the individual and the team.

**Is an account involved?**
Yes. The plugin connects the user's AI to Dazzer, and the user signs in there with a Dazzer account.

**Which address does the plugin reach?**
The listing shows a connection among the included items. It is called Dazzer, and it connects to `graph.dazzer.io`.

**Will it execute anything on the user's machine?**
The marketplace listing states: "It runs no hooks or scripts on your computer."

**What does the plugin add besides the connection?**
It adds Dazzer's rules for using the memory, delivered as skills. There are seven, and `using-dazzer` is described as the entrance to a Dazzer memory. The other six are `capturing-what-settles`, `checking-before-answering`, `handing-over-documents`, `keeping-your-place`, `saving-and-correcting` and `talking-with-the-person`.

**Does the plugin address lost working context?**
One skill does. The listing describes `keeping-your-place` as covering how an agent's working place survives a reset, a compaction or a fresh session, and it counts that among the things a person installed Dazzer for.